The founder of a small mobile app startup opened the month's Google Cloud bill and found that a few exploratory queries had cost far more than she expected. The BigQuery performance tips in the sql-queries skill, part of Anthropic's Data Analyst plugin, explain the cause: BigQuery billing is per byte scanned. The skill therefore says to avoid `SELECT *`, to always filter on partition columns (usually a date) to reduce bytes scanned, and to preview a query's cost with a dry run before executing a large one. Within partitions, it advises clustering on frequently filtered columns. For her count of distinct users across a very large table, it suggests `APPROX_COUNT_DISTINCT()`, which gives a cardinality estimate at large scale. For scripts she reruns with different values, it recommends `DECLARE` and `SET`.